A literature review tool on the Claude API runs long web searches. When a response comes back paused, the developer's code nudges it along by adding a user message that says "continue." That request fails with an error containing `was found without a corresponding ... block`.

The previous `stop_reason` was `pause_turn`, and a server tool was still waiting to run: its `server_tool_use` or `mcp_tool_use` block had no result block. The added user message keeps the waiting tool from running.

First confirm that the error doesn't end with ``but no `<name>` tool was provided`` or `is not available after the last message`, since a missing tool definition is checked first. Otherwise, remove the "continue" message, so that the request ends with the paused response as an `assistant` message.